**Our cloud team asked what role and tooling to give me for a command-line ZDR request on Amazon Bedrock. What do I tell them?**

Ask for AWS CLI 2.42.0 or later and a role that can run the two commands below, has `sts:GetWebIdentityToken` and `sts:TagGetWebIdentityToken`, and allows sessions longer than an hour.

```bash
aws iam enable-outbound-web-identity-federation

aws bedrock start-trusted-access-program-account-application \
  --program-identifier anthropic-zdr-platform \
  --region us-east-1
```

The first command turns on outbound identity federation, which lets AWS confirm to Anthropic that the account is yours. A `FeatureEnabled` error there means the feature was already on. The second requests access to zero data retention (ZDR) for your end customers and returns an `applicationToken`. Your session needs at least an hour left when you run them.